Code that logs expiry times has to allow for files that never expire. For those files, the Claude Files API object from `$client->files` carries `null` in place of a date, as long as the Anthropic PHP SDK (0.43.0 or later) is used without a beta header. A null-safe `?->` call handles both cases when formatting the property, which is named `expiresAt`.

```php
use Anthropic\Core\FileParam;

$temporary = $client->files->upload(
    file: FileParam::fromString($content, 'report.txt', contentType: 'text/plain'),
    expiresInSeconds: 86400,
);
echo $temporary->expiresAt?->format(DATE_ATOM), "\n";
```